Whether Claude is on in a Claude Tag Slack channel can be decided by a parent channel or by the workspace, and each has its own identifier prefix: `slch_` for the parent channel and `slws_` for the workspace. In the public beta Anthropic Terraform provider's `anthropic_beta_claude_tag_slack_channel` data source, the parent's identifier is `slack_channel_id` under `sources.enabled.slack_parent_channel`. The workspace's identifier is `slack_workspace_id` under `sources.enabled.slack_workspace`.

```text
slack_parent_channel.slack_channel_id  (String)  starts with slch_
slack_workspace.slack_workspace_id     (String)  starts with slws_
```